A new colleague joins the project and every call they make to Claude in Microsoft Foundry is refused, although teammates have no trouble. Missing permissions on the colleague's Azure account are one possible cause. Check whether a suitable Azure RBAC (role-based access control) role has been assigned, for example **Cognitive Services User** or **Foundry User**, and assign one if not. The error associated with this situation is `403 Forbidden`.